"Skill 3: Optimization Function Selection" is a reference file (`references/03-optimization-function.md`) in the scientific-problem-selection skill of the bio-research plugin, in Anthropic's knowledge-work-plugins GitHub repository. It helps scientists decide how a project should be evaluated. One of its worked examples is cryo-EM tomography, placed under the technology development framework, which has two axes. On "widely used," cryo-EM tomography scores LOW because it is complex, expensive and specialized. On "critical," it scores VERY HIGH because it generates data that are impossible to get otherwise.